Which part of a request changed between one turn and the next? On Claude models with preserved thinking, Claude Sonnet 5.5 among them, the answer matters because an edit to earlier content invalidates every later `thinking` block. Two approaches find the edit: diff successive request bodies in the fields the check compares, with the result named in the terms the Claude API itself uses, or grep the repository for code that commonly causes such edits. Both come from the migration workflow's Python 3 script `prefix_diff.py`, the second through its `--scan` flag.